A site reliability engineer looks after a customer-facing app that calls the Claude API. Forty developers in the same Claude Console organization have started using Claude Code, and she worries that a busy coding afternoon could use up throughput the app needs.

Her concern has a basis. Claude Code usage runs in an automatically created Console workspace named "Claude Code", and for most organizations the traffic in that workspace counts toward the organization's overall API rate limits.

The remedy is to cap the share that workspace can take. She opens the Rate limits page in the Claude Console and sets a rate limit for the "Claude Code" workspace. The word "most" is worth noting, because counting toward the overall limits is the usual case and is not stated for every organization.